**Q: New to Claude Desktop here. Where do I click to start bringing my claude.ai stuff over?**

Go to **Settings > Import & export** in Claude Desktop and click **Import…**. That opens the **Import from Claude** wizard.

Two things must be in place first. Claude Desktop has to be installed and running in third-party (3P) mode, where it uses your organization's own inference provider. Your administrator also has to have turned import on, by setting `claudeAiImport` with `enabled` set to `true` in the managed configuration. Import is off by default, and until it is on, the **Import & export** page is either missing or has no **Import…** button and reports that import is turned off.